For a coding bootcamp, Yasmin builds the container image in which sixty students run Claude Code. Every fresh container downloads the same plugins again, and she wants them baked into the image so class can begin promptly.

`CLAUDE_CODE_PLUGIN_SEED_DIR` is meant for bundling a pre-populated plugins directory into a container image. It holds the path to one or more read-only plugin seed directories, separated by `:` on Unix or `;` on Windows. At startup, Claude Code registers marketplaces from these directories and uses the pre-cached plugins without re-cloning.

Yasmin copies two pre-populated directories into her Linux image and points to them in the container's startup script:

```bash
export CLAUDE_CODE_PLUGIN_SEED_DIR="/opt/claude-seed/core:/opt/claude-seed/course"
claude
```

With a single seed directory, she would give one path and no separator.